**Running Claude Code web, mobile, and desktop sessions on your own hardware**

An organization on a Team or Enterprise plan that wants its Claude Code web, mobile, or desktop sessions to run on its own machines or containers can use self-hosted environments. Claude Code gained this capability on August 7, 2026, in version 2.1.224. The command that makes a machine or container available as a host for those sessions is `claude self-hosted-runner`. Team and Enterprise were the plans named for it in that release.